An accounting startup pulls fields from supplier invoices into a database. An earlier version of its pipeline kept breaking because the output contained extras nobody requested, such as added fields or helpful commentary. The team wants a model that does what the prompt says and stops there.

Claude Sonnet 5 fits this need because it reads prompts literally and explicitly, most of all at lower levels of the effort parameter, which trades capability for speed and cost. It does not quietly extend an instruction about one item to other items, and it does not infer requests that were never made. The benefit is precision. Claude Sonnet 5 generally performs better for API use cases with carefully tuned prompts, for structured extraction, and for pipelines that need predictable behavior. The team should list in the prompt every field and rule it wants applied.